A security engineer, Priyanka, finds that a contractor's repository has committed settings containing `sandbox.enabled: false`. Her Claude Code self-hosted runner (public beta, Team and Enterprise plans) logged a violation and started the session anyway. She wants such sessions blocked.

The runner was in the default mode of `--confine-repo-settings <mode>`. This guard flags a session whose repository settings try to grant read or write access outside the session's own workspace, set environment variables, or override the operator's sandbox or hooks posture, as `sandbox.enabled: false` and `disableAllHooks` do. It has three modes:

- `warn`, the default, logs the violation and still starts the session.
- `enforce` refuses the session.
- `off` disables the scan.

Priyanka passes `--confine-repo-settings enforce`, or sets the variable:

```bash
export SELF_HOSTED_RUNNER_CONFINE_REPO_SETTINGS=enforce
```